Teachers using a quiz-building site often leave a half-generated question bank and return whenever they have time. The developer stores the continuation token from `claude-haiku-5-5` in a database column and plans to reuse it at any later date.

That token is a resumption token from Resumable Messages, a Claude API beta enabled by the header `resumption-2026-10-08`. Such tokens have limits on both lifetime and size, so the site can't treat a stored one as permanent.

An expired token produces a 400 `invalid_request_error` with `resumption_token_unusable` in `error.details.error_code`. The site then continues without it: start the turn again, or send a `user` message asking Claude to continue after preparing the turn. The same code appears when a request falls outside the token's scope, and resending from inside the scope fixes that case.

Storage must also preserve the token exactly. A malformed one returns `resumption_token_invalid`, fixed by sending it unchanged.